**Draining a work queue from one webhook delivery on Vercel**

At most 25 work items are claimed and acknowledged when Anthropic's `session.status_run_started` webhook wakes the Vercel self-hosted sandbox quickstart in anthropics/claude-quickstarts. The poll → ack loop stops sooner if the self-hosted environment's queue runs empty. Before any polling starts, the incoming request has to be a `POST`, stay within a 1 MiB body cap and pass a signature check. All of this happens in the Vercel Function defined in `api/webhook.ts`, whose only export is `POST`.